Before writing any ingestion code for an online bookstore's internal dashboard, a developer asks his admin for a credential. The dashboard will show what has been happening in the company's Claude organization, and the admin wants to know exactly which permission it needs.

The data comes from the Activity Feed of the Compliance API, and reading that feed requires the `read:compliance_activities` scope. The scope must be on the key that makes the call, which can be either a Compliance Access Key or an Admin API key. The key travels in the `x-api-key` header:

```bash
curl --fail-with-body -sS -G \
  "https://api.anthropic.com/v1/compliance/activities" \
  -H "x-api-key: $ANTHROPIC_COMPLIANCE_ACCESS_KEY" \
  -H "anthropic-version: 2026-10-21" \
  --data-urlencode "limit=5000"
```

He asks the admin for a Compliance Access Key carrying `read:compliance_activities` and stores it in the environment variable shown above.